An MCP (Model Context Protocol) tool result can contain images as well as text, following a change in version 1.23.0 of the Anthropic TypeScript SDK (2026-12-18). Code that treats every `mcp_tool_result` content item as text must be updated to inspect each item's type, because the beta types now describe the items as text or image blocks. To use the feature, replace older MCP beta headers with `mcp-client-2026-11-21`.